**We're starting a new Claude Platform project with about five custom tools. What's the recommended way to wire up tool calling?**

Start with the tool runner, which is the recommended choice for most tool use implementations. It automatically covers three jobs: executing the tools, formatting their results, and managing the conversation.

Without it, those jobs fall to your code. Each time a Messages API response arrives with `stop_reason: "tool_use"`, you would find the `tool_use` blocks in `content`, run each tool from its `name` and `input`, wrap the outputs in `tool_result` blocks, and send the updated message history back to Claude. The recommendation says "most" implementations rather than all, so handling `tool_use` responses yourself remains an option.